**I'm cleaning up test agents on Claude Models on Google Cloud (Anthropic managed) and can't find the permission for deleting them. Which role has it?**

No role has it, because agents on this service can't be deleted. You can archive an agent instead, with `POST /v1/agents/{agent_id}/archive`. That route needs the Google Cloud IAM permission `agents.archive`, which `roles/claude.user` and `roles/claude.admin` include.

It's an understandable assumption, since neighboring resources do offer both operations. Sessions have `sessions.archive` and `sessions.delete`, environments have `environments.archive` and `environments.delete`, and vaults have `vaults.archive` and `vaults.delete`. The agent permissions stop at create, get, list, update and archive, so your cleanup script should call the archive route for agents.